A job candidate preparing for an interview at a fraud-detection company wants to understand how its leaders describe their purpose. For Inscribe, which uses Claude to power AI Risk Agents for banks and fintechs, the statement comes from Conor Burke, the company's CTO and co-founder. In Anthropic's case study he said: "We aim to create instant trust in financial services and unlock superhuman abilities for risk teams with AI." The case study adds that this goal required an AI solution able to automate tasks while keeping strict data privacy and security standards, a balance it calls delicate in the highly regulated financial sector.